**A strong and a weak Binder Gauntlet write-up, compared**

A run of Binder Gauntlet, the miniprotein binder design skill in Anthropic's anthropics/life-sciences repository, produces a report (`report.md`) and a validation dossier (`dossier.md`). The guide's criteria separate a good write-up from a poor one as follows.

| Topic | Strong write-up | Weak write-up |
|---|---|---|
| Site choice | It names residues that exist in the deposited entry and says what binding there would do: "The face PD-1 engages in entry 4ZQK, so a binder there competes with PD-1". | It offers "A hydrophobic patch", which is not a reason. |
| Effect of the checks | The dossier's "set aside" section has entries, and the report says which candidates Claude dropped or redesigned mid-run. | The "set aside" section is empty. |
| Interface scores | They are described as predictor confidence in a modelled interface. | Designs are called binders or ranked by "affinity". |
| Developability | The numbers are descriptors shown against reference proteins. | A pass or fail is given where the literature has no threshold. |
| Gaps | The dossier's last section lists what was not assessed. | The gaps are not listed. |

The guide names four mid-run reasons for dropping or redesigning a candidate: an interface liability, a hydrophobic free face, a self-association hit and a failed monomer refold. If Claude wrote the dossier only after the final pick, the dossier should say so.

For developability, §2 of the skill's `backtests.md` supplies a public reference panel of small-protein drugs with computed descriptor ranges. It flags three round-one problems in helical de novo designs. Alanine-rich stretches read as hydrophobic on sequence scales, Asn and Asp motifs in the interface are prone to deamidation, and a design with neither tryptophan nor tyrosine cannot be measured by A280.